`StartRawRecording()` enables raw data access for a Zoom Meeting SDK bot, according to "Transcription Bot (Linux)" in the partner-built Zoom plugin for Claude. The guide calls it from `onMeetingStatusChanged`, an `IMeetingServiceEvent` callback, when the status is `MEETING_STATUS_INMEETING`. Before that, the bot fetches the recording controller and checks permission with `CanStartRawRecording()`. Error handling is abbreviated below.

```cpp
void onMeetingStatusChanged(MeetingStatus status, int iResult) override {
    if (status == MEETING_STATUS_INMEETING) {
        auto* record_ctrl = meeting_service->GetMeetingRecordingController();
        SDKError can_record = record_ctrl->CanStartRawRecording();
        // ... log and return unless SDKERR_SUCCESS
        SDKError err = record_ctrl->StartRawRecording();
        // ...
    }
}
```